Three things mark the answer to a browser call that never ran because a previous action in Claude's turn went wrong. The result is flagged as an error, with `is_error` true. It repeats the `toolset_name` found on the skipped call. Its content is one prescribed sentence, which can't be reworded: `Not executed: an earlier action in this turn failed.` Together they form the `tool_result` for a skipped call in the browser toolset, a beta feature of the Anthropic Python and TypeScript SDKs.